# Post-incident review: failed Claude API calls on December 1, 2026

*This is an illustrative review for a support-chat application that calls the Claude API.*

**What happened.** Two routes returned errors on every call. The ticket-summary route requested `claude-sonnet-4-5`, and the live-reply route sent a request with these fields:

```json
{"model": "claude-opus-4-8", "speed": "fast"}
```

**Cause 1: a retired model.** Anthropic retired Claude Sonnet 4.5 on the Claude API on November 30, 2026, and all requests to it returned an error from then on. An on-call engineer tried the dated ID, `claude-sonnet-4-5-20250929`, which failed too, because the retirement covered both names. The route recovered once it moved to Claude Sonnet 5.5, the recommended upgrade.

**Cause 2: a removed option.** Fast mode, which a request asks for with `speed: "fast"`, was removed for Claude Opus 4.8 on the same day. The model itself stayed available, so only the combination failed. We had two valid fixes: delete `speed` and remain on Claude Opus 4.8, or migrate to Claude Opus 5.5 and keep `speed: "fast"`. We deleted the field first, to restore service:

```json
{"model": "claude-opus-4-8"}
```

**Latent risk found during review.** A third route sends fast mode requests to another model and names Claude Opus 4.8 as its fallback. It did not fail during the incident, but the November 30 change called for checking that model's fallback entry whenever fast mode requests can fall back to it. The Fallback with fast mode documentation says what to set for `speed`, both with server-side fallback and with the SDK middleware.

**Actions.** The live-reply owner will evaluate Claude Opus 5.5 to regain fast mode, and the third route's owner will correct the fallback entry.